During outages, the sales director at a furniture retailer keeps asking Bogdan one thing: is online ordering affected? She has no use for the names of servers and queues.

PagerDuty's business services speak at her level. The pagerduty-api skill in Anthropic's claude-tag-plugins repository describes them as business-level services, that is, stakeholder-facing groupings. Bogdan can list or create them at `GET/POST /business_services`, and he can read, change or delete one at `GET/PUT/DELETE /business_services/{id}`.

The director's question is answered by this call, which returns the current impact state for business services:

```
GET /business_services/impacts
```

If Bogdan also wants to know which status dashboards the account has, `GET /status_dashboards` lists the configured ones.